Get Agent (Amazon Bedrock), the beta Claude API endpoint that retrieves one Managed Agents agent, can be called with curl. The command reads the AWS Region, the agent ID and three AWS credentials from environment variables, sets two Anthropic headers, and signs the request with AWS SigV4:

```bash
curl https://bedrock.$AWS_REGION.amazonaws.com/anthropic/v1/agents/$AGENT_ID \
    -H 'anthropic-version: 2026-10-21' \
    -H 'anthropic-beta: managed-agents-2026-04-01' \
    --aws-sigv4 "aws:amz:$AWS_REGION:bedrock" \
    --user "$AWS_ACCESS_KEY_ID:$AWS_SECRET_ACCESS_KEY" \
    -H "x-amz-security-token: $AWS_SESSION_TOKEN"
```